**`TaskGet` output in the TypeScript Agent SDK**

`TaskGet` returns the full record of one task in the `task` field of `TaskGetOutput`: `id`, `subject`, `description`, `status`, `blocks` and `blockedBy`. When the ID is not found, `task` is `null`. From Claude Code v2.1.268 (SDK v0.3.268), the tool comes by default only with Claude Opus 4.7, Claude Sonnet 4.6, Claude Haiku 4.5 and earlier models, and every other model needs an opt-in.

```typescript
type TaskGetOutput = {
  task: {
    id: string;
    subject: string;
    description: string;
    status: "pending" | "in_progress" | "completed";
    blocks: string[];
    blockedBy: string[];
  } | null;
};
```